The World Monitor plugin for Claude covers six kinds of information, according to its Claude marketplace listing: world news briefs, country risk, armed conflict, maritime chokepoints, natural hazards and market snapshots. All six are supplied by the World Monitor MCP server. The listing groups them together under the description of source-backed global intelligence delivered in Claude.